**What a `401` on an Auto mode review request looks like**

A `401` from an LLM gateway or its provider, returned for a request that asks for the provider's Auto mode review, looks different in Claude Desktop on third-party (3P) depending on how users authenticate. Where people sign in through an identity provider, the session may spend a few minutes retrying, after which the Code tab reports `Authentication failed`. With a static API key there is no such wait, and Code immediately reports `Credentials rejected`.